Priya has just joined a platform team at a logistics company. Her first task is to find out where the organization's trace data from Anthropic is being sent, and the team does everything through Terraform.

The Anthropic Terraform provider has a data source for this, named `anthropic_telemetry_destinations`. A telemetry destination is a registered OTLP/HTTP endpoint that the API delivers traces to. The data source returns the destinations in `items`, a read-only attribute list, so Priya can read them but can't set them there.

```hcl
data "anthropic_telemetry_destinations" "all" {}

output "destination_ids" {
  value = data.anthropic_telemetry_destinations.all.items[*].id
}
```

Running `terraform init` installs the provider from the Terraform Registry when the configuration uses `source = "anthropics/anthropic"`, the only official source address. The provider is in public beta, so breaking changes may require updates to her configuration.